A developer has an overnight code-refactoring agent, with a prompt and surrounding control code built for an older Claude model. He is switching it to Claude Fable 5.2 and wants to know which parts deserve review before the first long run.

The Claude Platform guide "Prompting Claude Fable 5.2", which also applies to Claude Mythos 5.2, describes differences from earlier models. Its topics are:

- effort calibration
- finishing long tasks
- approvals
- code ownership
- user-facing progress updates
- subagent delegation
- caution that builds up
- prompts and harnesses designed for earlier models
- final reports
- safeguard refusals

His control code is such a harness, the program that runs the model in a loop, so that topic matches his case directly. Finishing long tasks, code ownership and final reports also bear on overnight refactoring. He reads this guide first and Anthropic's general prompting techniques afterward.